**What do I actually need to switch on so that agents on our self-hosted Claude Managed Agents server get signed tokens? I can't find an "enabled" flag.**

You don't need one. Agent identity, the feature that issues agent tokens, turns on as soon as any `agent_identity.*` setting is present. From that point the server needs two things. The first is `agent_identity.issuer` (environment variable `CMA_AGENT_IDENTITY__ISSUER`), an `https://` URL that every agent token carries in its `iss` claim. The second is exactly one location for the signing key: `key_file`, `key_secret`, or `kms_key`. A minimal setup is an issuer plus one key source:

```yaml
agent_identity:
  issuer: https://agents.example.com
  key_file: /etc/cma/signing-key.pem
```

Neither setting has a default, so you supply both yourself.